A makerspace instructor has built a batch of identical boards for a workshop, and each attendee must find their own board when connecting from the Claude desktop app. The Hardware Buddy BLE Protocol, which the Claude desktop apps speak over Bluetooth LE, handles this through the advertised name. A device should advertise a name that starts with `Claude` over the Nordic UART Service, the de-facto serial-over-BLE standard, because that prefix lets the app's device picker filter to it. Boards that all advertise the same name would look alike in the picker, so the instructor appends a few bytes of each board's Bluetooth MAC address to the name. That keeps multiple devices distinguishable, and each attendee can match a list entry to a board.